Bling MCP, the Claude marketplace plugin that connects a Bling ERP account to Claude, is described in its listing as having a token-efficient design. The listing says the plugin features a curated set of 49 targeted commands. Those commands are designed, in the listing's words, "to minimize token usage and keep AI sessions cost-effective."